Halfway through a database migration, Sunniva wanted to reread the plan Claude had written earlier in her Claude Code session. Scrolling back through the long terminal history to find it was slow, and she preferred to have it in view as its own document.

The `open` argument of the Claude Code `/plan` command handles this. Run in a local terminal session, it opens the session's plan in the sidebar or in your editor:

```
/plan open
```

One side effect is worth knowing beforehand. When `/plan open` uses your editor, Claude Code also turns on plan mode. So when the plan came up in Sunniva's editor, her session had switched into plan mode as well. She was running Claude Code in a terminal on her own laptop, which is the kind of session this form is meant for.